**Activating a Claude Code output style from a settings file**

An output style (a markdown file of saved instructions for Claude's role, tone, and format) has to be activated after it is created, and that can be done in a file instead of with a CLI command. The file to edit is `.claude/settings.local.json`. For a style named `Explanatory`, the entry looks like `{"outputStyle": "Explanatory"}`, where the key that Claude Code reads is `outputStyle`.